**Q: Since reading a Claude Tag Bundle's repositories hides some GitHub access, I'm nervous about writing the lists back. Will my update accidentally remove the access I couldn't see?**

It won't, with one exception. In Anthropic's beta Organization API, a read of a Bundle's repositories omits access to a personal account's repositories and access that Claude's GitHub App cannot use now. Update Bundle Repositories (`POST /v1/organizations/claude_tag/bundles/{bundle_id}/repositories`) leaves access that a read does not return as it is.

The exception applies when the update adds an `owner/*` entry. Adding `owner/*` removes access to a repository that Claude's GitHub App no longer reaches in that GitHub organization. Apart from that case, replacing the write-access or read-only list does not touch the access you couldn't see.